A structural biologist attaches a protein structure to a Claude Science chat in Claude, then switches to another program every time he wants to look around it.

He can explore it in Claude. Selecting the attached file in the chat on a computer opens it in an interactive viewer. The same holds for an attached molecule, sequence alignment, genome track or notebook.

Some organizations get a different result. In HIPAA organizations and some Enterprise organizations, including those with the Compliance API turned on, the file opens as plain text instead. On Team and Enterprise plans, interactive viewers also need **Artifacts** on, which an Owner can check under **Organization settings > Artifacts**.